LangChain v1, the name that the Claude Cookbook tutorial "Claude RAG agents with LangChain v1" (March 14, 2024) uses for the `0.1.x` releases, changed the preferred way of doing many things relative to versions `0.0.3xx`. Agents were among the areas affected. As the tutorial describes it, initializing and using an agent became generally clearer than before. Many abstractions are still present, but developers can get closer to the agent logic itself and are encouraged to do so. The shift can be confusing at first.